"Why it changed" is the entry that the Claude for Manufacturing `quote-build` skill singles out as the one that matters in a quote's change record, the log kept for each revision. Six months later, the skill says, somebody needs to know whether the price dropped because the quantity went up, because a material price was re-checked and had fallen, or because somebody gave away four points of margin to win the job. It calls these "three completely different facts" and adds that only one of them is repeatable.